**Q: Can hookify react to what I type, rather than to a tool the agent runs?**

Rules with `event: prompt` do that: they trigger when the user submits a prompt and match the prompt's content. The writing-hookify-rules skill in Anthropic's hookify plugin labels this event type advanced. Its example uses one condition, checking whether the `user_prompt` field contains the text `deploy to production`, and shows a production deployment checklist on a match:

```markdown
---
event: prompt
conditions:
  - field: user_prompt
    operator: contains
    pattern: deploy to production
---

Production deployment checklist:
- [ ] Tests passing?
- [ ] Reviewed by team?
- [ ] Monitoring ready?
```

The `contains` operator is a substring check on the submitted prompt.